A print shop's quoting assistant has two jobs: slicing a customer's 3D model, which takes minutes, and listing the available printers, which is instant. The developer assumed that Claude would ask for one job per reply, so quotes break when both requests arrive together.

This is parallel tool use. In the Claude Messages API, one response can hold several tool calls (`tool_use` blocks), and some of them can be async, meaning that the application runs the work in the background and delivers the outcome later.

The loop has to go through every call in the response. It answers the printer lookup right away. It starts the slicing job, answers that call with a running result, and sends the final output afterward as a late result.

Async tools work only on models that support them. The SDK's tool runner doesn't support them, so the shop's loop calls the Messages API directly.